**Unsigned extensions loading despite a managed profile**

Unsigned desktop extensions loading on managed devices, or, on standard deployments, extensions being allowed and the extension directory appearing, could point to outdated key names. A breaking change in Claude Desktop v2.37337.1, dated 2026-10-13, turned `isDxtEnabled`, `isDxtSignatureRequired`, and `isDxtDirectoryEnabled` into unrecognized keys whose settings were ignored. Restoring the policy meant copying each value to the new names: `isDesktopExtensionEnabled`, `isDesktopExtensionSignatureRequired`, and `isDesktopExtensionDirectoryEnabled`.